Marcus, a platform engineer, set up his Terraform plugin to be recommended whenever Claude runs Terraform. In a test session of Claude Code, Claude ran `cd infra && terraform plan`, yet no suggestion appeared.

The cause is how the `cli` signal in `relevance.signals` works. For every shell command Claude runs, Claude Code records a single command name: the first token left after skipping leading environment variable assignments and `sudo`. A compound command counts only for its leading command, so Marcus's test recorded `cd`. By contrast, `sudo terraform plan` records `terraform`, and so does a `terraform` call preceded by a variable assignment.

Marcus adds a second signal in `marketplace.json`, so reading a Terraform file also triggers the suggestion:

```json
"relevance": {
  "topic": "Terraform",
  "signals": {
    "cli": ["terraform"],
    "filesRead": ["**/*.tf"]
  }
}
```